**Q: Someone is rotating off our project but staying at the company. I believed the Claude Admin API could only remove people from the whole organization. True?**

No, the Python SDK has two removal calls. One takes a person out of a single workspace, and the other takes them out of the organization:

```python
import anthropic

client = anthropic.Anthropic()

# One workspace only: returns an object with user_id
removed_member = client.organization.workspaces.members.remove(
    "user_01WxYzAbCdEfGhJkMnPqRsTu", workspace_id="wrkspc_01JwQvzr7rXLA5AGx3HKfFUJ"
)
print(removed_member.user_id)

# Whole organization: returns an object with id
removed_user = client.organization.users.remove("user_01WxYzAbCdEfGhJkMnPqRsTu")
print(removed_user.id)
```

Your case needs only the first call. The second is for someone who leaves entirely. In a Claude Console organization, both calls send an access token from `ANTHROPIC_AUTH_TOKEN`, with `ANTHROPIC_API_KEY` unset, because the SDK sends the key when both are set. Claude Enterprise organizations use the User management samples instead.